**A listed plugin isn't necessarily a loading plugin in Claude Tag**

A plugin that was deleted, hidden along with its marketplace, or withheld by content scanning stops loading but can still appear in a Bundle's list. The same list may show plugins later hidden from members, plus entries saved through claude.ai that aren't plugin IDs at all. All are safe to return unchanged in an update. This unpaginated list, which reports what the Bundle holds and omits load status, comes from Get Bundle Plugins in the Claude Tag API, a beta for Claude Enterprise organizations only.